**Finding the hard questions before the meeting**

The hardest board questions come from data the presenter glossed over. A way to find them early is to have Claude Cowork, which saw all the raw data while building the deck, argue the opposing side. The user requests the three toughest questions and the weakest parts of the narrative. Claude is then asked to revise the speaker notes with a way to handle each one, supported by specific figures cited from the data appendix.